**`temperature`, `stopSequences` and `metadata` in MCP sampling**

`temperature`, `stopSequences` and `metadata` fine-tune a Model Context Protocol (MCP) sampling request, in which a server asks the client for an LLM completion. `temperature` controls randomness: higher values are more random, lower values are more stable, and the valid range depends on the model provider. `stopSequences` is an array of sequences that stop generation. `metadata` holds additional provider-specific parameters. The client MAY modify or ignore all three, for example when its model does not support them. Sampling is deprecated as of protocol version `2026-07-28`.